**What do I need installed to set up Claude Managed Agents with `ant apply`? We're on Claude Platform on AWS, and I may not be allowed to install the CLI.**

The flow expects version 2.18.0 or newer of the `ant` CLI; run `ant --version` to check, and upgrade if yours is older. On Claude Platform on AWS you skip `ant auth login` and set two environment variables instead: `AWS_REGION` and `ANTHROPIC_AWS_WORKSPACE_ID`.

If the CLI can't be installed, fall back to the SDK, using the client for Claude Platform on AWS. Write a one-time setup script that calls `environments.create()` first and `agents.create()` second, then save both IDs for your runtime code. A label such as `# ONE-TIME SETUP - run once, save the IDs` makes its purpose clear.